**Q: What kinds of things are a good fit for MCP resources? I'm planning a server and sorting out what goes where.**

Resources on a Model Context Protocol (MCP) server are read-only endpoints addressed by URI, so they suit data that a client needs to read. They are ideal for:

- providing autocomplete data, such as a list of documents
- fetching file contents or database records
- exposing configuration data
- serving any other read-only information your client needs

A document server could cover the first two with a pair of resources: `docs://documents` supplies the list of document IDs for autocomplete, and `docs://documents/{doc_id}` returns one document's contents. Resources are meant for fetching information rather than performing actions, which is a useful test when you sort your features.